Subscribers on Pro, Max, Ultra, Team, or Enterprise plans can watch their app run in Apple's iOS Simulator inside Claude Code Desktop, provided they are on macOS. Access is missing in two cases: when you work through a third-party provider, and when your Enterprise organization has turned on a HIPAA configuration. The feature these rules govern is the iOS Simulator pane, and its release status is public beta.